**Q: My impression is that nobody normally has to push new versions of `@anthropic-ai/sdk` to npm by hand, as long as changes go through the release pull requests. Do I have that right?**

You do. The CONTRIBUTING.md of anthropics/anthropic-sdk-typescript, the repository of the Anthropic SDK for TypeScript, says that changes made via the automated release PR (pull request) pipeline "should publish to npm automatically." The condition matters: the automatic publish applies to changes made through that pipeline. If changes aren't made through it, the guide says you may want to make releases manually, and the manual route it describes is running the `Create releases` GitHub action.